The `search` skill in Anthropic's enterprise-search plugin tells Claude to run all of its sub-queries, the per-tool versions of the user's question, simultaneously: "Do not wait for one source before searching another." Each result is to be captured with metadata, namely timestamps, authors, links and source type. Claude is also to note any connected tool that fails or returns errors, and one failure must not block the others.